The Zoom for Claude connector, according to its Claude marketplace listing, allows users to search their Zoom meetings using natural language. It also retrieves meeting assets, a term the listing uses for the materials attached to a meeting. The examples of meeting assets it names are AI summaries, docs, recordings, and whiteboards. A user can therefore describe a meeting in ordinary words and then pull up those materials through Claude.